A person in sales, product, legal or operations who is setting up Claude Cowork can start from a package that already matches the role's usual tools with skills for its central workflows. Anthropic publishes these packages as ready-made plugins, each a bundle of connectors to work systems plus skills, which are repeatable task instructions. If no published plugin offers what a team requires, the team can build its own plugin from scratch.